A sports recap generator keeps separate workspaces for staging and production. Its release script holds an access token with the `org:admin` scope, tied to the staging workspace, and cannot even list the URLs where Anthropic sends organization events.

The workspace scoping is the cause. For organization webhooks, a Claude API beta (header `webhooks-2026-10-07`) managed under `/v1/organizations/webhooks`, an `org:admin` token scoped to a workspace other than the organization's default workspace can't make any management request, reads included.

The script has alternatives. Any other `org:admin` token works, and so does a personal or service account key that is scoped to the organization. Each of these is limited by the account's organization role: `developer` or `admin` to list or get endpoints, and `admin` to create, update, or delete them or to replace a signing secret. An Admin API key can make every request.